# How to Trace Why Claude Is On in a Slack Channel

These steps use the `anthropic_beta_claude_tag_slack_channel` resource, which the Anthropic Terraform provider (public beta) offers for Slack channels set up for Claude Tag.

1. **Confirm the channel.** Check the two required strings in the `slack` block. A `channel_id` is Slack's identifier for the channel and starts with `C` or `G`. A `workspace_id` is Slack's identifier for the workspace the channel is in and starts with `T`.

   ```terraform
   slack = {
     channel_id   = "C0456EFGH"
     workspace_id = "T0123ABCD"
   }
   ```

   Do not edit these values to test another channel, because changing `slack` destroys and re-creates the resource.

2. **Read the channel's own switch.** The Boolean `settings.enabled` says whether Claude is on. A channel value of `true` turns Claude on even when the workspace stores `false`, so a workspace that is switched off does not settle the question. Null clears the channel's value.

3. **Open `sources`.** This read-only attribute gives the settings level, meaning the place a value comes from, for `enabled`, `environment_id`, `guest_policy`, `instructions`, `model` and `reply_mode`.

4. **Find the level behind `enabled`.** The nested attributes of `sources.enabled` are `default`, `slack_channel`, `slack_default`, `slack_grid_channel`, `slack_parent_channel` and `slack_workspace`, one for each settings level.

5. **Trace the instructions if they are also in question.** Unlike `sources.enabled`, `sources.instructions` is a list. It includes every level that adds text to `instructions`, ordered from the broadest, which is also the order their text is joined in. An empty list means that no level contributes text.